When planning review work for a case that Anthropic has sent, take the case's `created_at` value and count 7 calendar days forward: investigation and reply both have to fit inside that period. The reply can't be corrected later, because submitting it closes the case. That single, final submission is the response to a Safety Case, which a team's own tools can send through the beta Safety Cases API.